**Strings or JSON? What format do config values take for Claude Desktop on 3P?**

The format follows the place where you set the value. For Claude Desktop on third-party (3P) configured on the device, a macOS profile and the Windows registry take strings. The Linux managed file, `/etc/claude-desktop/managed-settings.json`, takes JSON, and so does a response from a bootstrap server.

The Enterprise Admin Console, the option where Anthropic hosts the settings on claude.ai, gives you three ways to supply values. You can fill in fields on the console's pages, import a file, or send JSON in an Admin API request.